To forecast the cost of long sessions in a chess-coaching chat built on Claude Opus 5.5, a developer added up the short reasoning recaps from each earlier reply and treated that sum as extra input. His forecast came in far too low.

The recaps are summaries of thinking, the reasoning Claude does before it answers. When a thinking block from an earlier turn stays in the context of a Claude API request, it is billed as input tokens, and it is measured at the length of the full thinking, not the summary. A move analysis that took thousands of thinking tokens returns at that size even if its summary is a paragraph.

Which earlier blocks are kept depends on the model, so the forecast should be checked again after a model change. A block that the API strips or drops isn't billed.